**Lifecycle rules in an EFS bucket on Google Cloud Storage**

Lifecycle rules on the bucket itself handle deletion of Sealed Safety Data in customer-owned storage on Google Cloud Storage. Customer-owned storage is the part of Enterprise Frontier Safeguards (EFS, in beta on Claude Platform) that keeps this data in your own cloud account. The rules work in two stages for each object. They delete it after it's 28 days old, and they permanently remove it at least a day after that deletion.